A cached prefix on the Claude API can be built only from input that meets two conditions at once: it is shared across requests, and it is byte-stable, meaning identical byte for byte each time. Content unique to a single request never caches. Prompt caching therefore has a small savings ceiling on a workload made mostly of per-request payload, and also on one whose stable input is already well cached.